To save money, the developer of a concert-ticket comparison app forbids Claude from running any code during web lookups and does the price arithmetic in separate app logic.

That restriction saves nothing on code execution charges. On the Claude API, when a request includes `web_search_20260209`, `web_fetch_20260209` or a later version of either tool, code execution in that request carries no additional charge beyond standard token costs. The waiver covers two uses of the sandbox: dynamic filtering, where Claude filters web results with code before they reach the context window, and any code Claude runs directly, such as averaging ticket prices.

The condition applies request by request. If the app sends a follow-up request that uses the code execution tool with neither web tool included, standard code execution pricing applies to it.